Someone who automated their entries, or who went past the permitted number of entries, lost every entry and was disqualified. Getting around the limit with several email addresses, several identities or several devices was forbidden as well. Anthropic set these terms, which covered robotic, automatic, programmed and similar methods, for the Claude 4 Invite Sweepstakes, its 2025 Claude.ai referral promotion.